**I'm new to the Zoom Meeting Web SDK. When a poll opens during a webinar, how does my page find out so it can show it, and how does it know when the poll is over?**

Two events cover this, and you subscribe to both with `client.on(...)`, where `client` is the object returned by `ZoomMtgEmbedded.createClient()`. The `poll-started` event delivers the poll itself in `payload.poll`, which you can hand to your display code. The `poll-ended` event tells you that the poll has finished. The Zoom plugin's Meeting SDK webinars reference handles them like this:

```javascript
client.on('poll-started', (payload) => {
  console.log('Poll started:', payload.poll);
  displayPoll(payload.poll);
});

client.on('poll-ended', (payload) => {
  console.log('Poll ended');
});
```

In that example, only the `poll-started` handler reads anything from its payload.